**How to delete a session without losing its last memory changes (self-hosted Claude Managed Agents)**

When a session uses a memory store, its sandbox may hold changes that it hasn't saved yet. Deleting the session at that point loses them, and nothing brings them back afterward. The procedure below gives the sandbox time to save. Follow it every time you delete a session that uses a memory store on a self-hosted Claude Managed Agents server.

1. **Aim your client at your own server.** If you work from cURL samples, swap `https://api.anthropic.com` for `$ANTHROPIC_BASE_URL`. Leaving the original address in place sends your credential to Anthropic.
2. **Wait for the session to leave the `running` state.** Your server can refuse to archive a session that is still running.
3. **Copy out what you want from `/workspace`.** Archiving removes the volume, so this has to happen first.
4. **Archive the session.**
5. **Wait 2 minutes, and only then delete it.**

Archiving also plays a part in disk cleanup on Docker Compose. After you copy the files that you need and archive finished sessions from your API client, this command permanently removes the volumes of sessions that are archived or past the idle limit:

```bash
docker compose exec sandbox cma-clean-workspaces now
```

Run it from the directory that holds `docker-compose.yml`, and export `COMPOSE_PROJECT_NAME` beforehand if your stack has a custom project name. It suits a disk that is low on space, and a disk that is already full needs the full-disk recovery steps instead. Avoid pruning volumes as a shortcut, since that can delete files that belong to live sessions.